The value of `previous_message_id` depends on where a request falls in the conversation. In Claude API cache diagnostics, the opening request sends `null` (`None` in the Anthropic Python SDK). That opts in, and the response's `diagnostics` comes back `null` since no earlier request exists for comparison. From the second turn onward, the value is the `id` of the most recent response, so it changes on every turn.

```python
# First turn
diagnostics={"previous_message_id": None}

# Second turn, where r1 is the first response
diagnostics={"previous_message_id": r1.id}

# Third turn, where r2 is the second response
diagnostics={"previous_message_id": r2.id}
```